Suggestion cards in Claude Desktop gained a direct way to add what they suggest in v1.26832.0, released on 2026-08-06. Two kinds of item were covered. Suggested skills could be added from their cards in local sessions, and plugins from a user's personal marketplaces could be added from their cards as well.